# Design Note: A Remote MCP Server With Slow Jobs

**Context.** We are building a Model Context Protocol (MCP) server on protocol version `2026-07-28`. It generates reports, it is hosted away from users' machines, and some reports take a long time. This note records three decisions.

**Decision 1: Streamable HTTP as the transport.** Of MCP's two transports, stdio connects local processes on one machine, while Streamable HTTP enables remote server communication. Clients deliver their messages to us by HTTP POST, and Server-Sent Events are available as an option where streaming is wanted. For authentication, the transport supports standard HTTP methods, among them bearer tokens, API keys and custom headers. We will use bearer tokens and follow MCP's recommendation to obtain tokens through OAuth.

**Decision 2: Each request is processed on its own.** MCP is a stateless protocol. A request contains all the information needed to handle it, and a server draws no inference from requests that came before. Our handlers read the protocol version and the relevant capabilities (the features and operations a party supports) from the `_meta` field of the request at hand. Clients should put their identity in `_meta` too, but they can be configured not to, so handlers must tolerate its absence.

**Decision 3: The Tasks extension for long reports.** Beyond its server and client primitives, MCP supports optional extensions built on the core protocol. The Tasks extension fits this workload: the server returns a durable handle for a long-running request, and the client polls for status and retrieves the result later.

**Caveat.** Tasks is an optional extension and is not part of the core protocol.